A sales team's account-research agent runs on Claude Managed Agents and writes a briefing on each prospect. The CRM import that follows needs fixed fields such as company size and industry, and the developer keeps looking for a way to force the agent's answer into that shape.

Schema-constrained responses come from structured outputs, and Managed Agents does not support them. The feature is available through the Messages API (`/v1/messages`), where it works on all models.

One workable design leaves the research in Managed Agents and adds a separate Messages API request for the formatting step. That request carries the briefing text as the user message and the CRM schema in `output_config.format`, and Claude returns matching JSON in the response's text content block. The import code should check the stop reason before parsing, since a refusal or the token limit can end a response early.